# Timeline of one matter: `zenith-renewal`

This sequence follows a single matter through the matter-workspace skill of the regulatory-legal plugin (anthropics/claude-for-legal). A matter is one client engagement stored in its own folder, and `zenith-renewal` is its slug, or folder name. Matter workspaces must be enabled, since they are off by default.

**1. Opening.** The user runs `/regulatory-legal:matter-workspace new zenith-renewal` and answers the intake interview. No conflicts check takes place: the intake captures what the user declares, and conflicts remain the job of the practitioner or firm. The skill seeds `history.md`, an append-only log ordered newest first, with a dated "Matter opened" entry. That entry notes that intake is complete, gives the slug and the active status, and keeps any initial context worth preserving beyond `matter.md`.

**2. Activation.** Creating a matter does not make it active, so the user runs:

```
/regulatory-legal:matter-workspace switch zenith-renewal
```

The skill directs Claude to verify that `matters/zenith-renewal/matter.md` exists, edit the practice-level CLAUDE.md so that the line reads `Active matter: zenith-renewal`, and show the matter.md summary for the user to check. Had the file been absent, Claude would be directed to offer the `new` subcommand instead.

**3. Closing.** On `/regulatory-legal:matter-workspace close zenith-renewal`, Claude is to confirm that the folder exists, append a "Closed" entry dated that day to `history.md`, and move `matters/zenith-renewal/` to `matters/_archived/zenith-renewal/`. Because this matter was still active, the `Active matter:` line becomes `none — practice-level context only`.

**4. Afterward.** The files remain in the archive, because closing never deletes a matter. The skill does not enforce retention, and retention policy is outside its scope.